**I've written my first elicitation flow. How do I see whether it really works in Claude?**

Add your remote MCP server to Claude as a custom connector and watch a real call. Elicitation is the Model Context Protocol feature that lets the server ask the person for input, by form or link, during a tool call, and Claude's support for it applies to specification version 2026-07-28.

In a chat conversation, Claude shows the request when the call declares `elicitation` in `params._meta["io.modelcontextprotocol/clientCapabilities"]`, so read that value on every `tools/call`. The declaration doesn't promise that a person sees the request. Before testing on a phone, update the Claude mobile app, because older versions don't always show one. Non-interactive mode (`claude -p`) is unsuitable, since nobody is there to answer.